**A colleague sent me a git URL for a Claude Code plugin. Can I install straight from it inside a session? What about from a folder on my disk?**

The git address works on Claude Code v2.1.337 or later, in an interactive terminal session:

```text
/plugin install <git address>
```

When you type that command, Claude Code installs the repository's plugin at user scope. A repository holding several plugins is handled differently: you get a list of their names instead of an install.

A folder won't work with this command. Passing a path gives you the error `Marketplace "<name>" not found`.